Kenji, an architect at a growing property-management startup, is drafting the design document for the company's most ambitious automation so far. He wants to know which requirements belong in the first draft and cannot be left for later.

Anthropic's article "Building AI agents for startups" (November 3, 2025) says that building AI agents for larger challenges successfully requires incorporating three capabilities from the start. The first is to build with modularity, so components can be swapped and capabilities added without rebuilding everything. The second is to make agent decisions visible, so the team can trace how a conclusion was reached. The third is to keep humans in the loop where it matters, with agents flagging specific situations for approval. Following Anthropic's list, Kenji gives each of the three its own heading in the design.